A merged pull request or a completed task is the moment when a Claude agent's skills get updated in Notion. At that point, by Eric Liu's account, Claude picks out what the agent can learn from the work and returns those lessons to the skills. Liu, a Notion product manager interviewed by Anthropic about Claude Managed Agents, said this makes a lot of the skills, which describe how work is done, basically auto-maintained.